**History first, request second, result last**

Reporting a finished file edit in the example `primes.py` repair with `claude-opus-5-6` takes three layers of conversation. The previous messages lead. Claude's `assistant` turn follows, holding its `text` block and the `tool_use` block that asked for the edit. The `user` turn with the `tool_result`, which states the outcome, closes the list. The request also repeats the definition of the Claude API text editor tool:

```python
tools=[{"type": "text_editor_20250728", "name": "str_replace_based_edit_tool"}]
```

In the Python SDK, this ordered list is the `messages` argument of `client.messages.create`.